A nightly cleanup job at a marketing agency counted on a refusal. It tried to remove old packaged capabilities for Claude, and anything that still had saved revisions was rejected and survived. Tomasz, who inherited the job, needs to know whether that safety net outlasts an SDK upgrade.

It does not. Version 1.68.0 (2026-08-27) of the Anthropic Go SDK changed `client.Beta.Skills.Delete()`, the delete method of the beta Skills service. Previously the call was refused while any version of the Skill existed. The release made it delete the Skill together with all of its versions. Tomasz's job needs its own check of which Skills to keep before it calls the method.

The return type changed in the same release, so code that names it must be edited:

```text
before 1.68.0: BetaSkillDeleteResponse
from 1.68.0:   BetaDeletedSkill
```